**Q: When checking answers for an MCP evaluation, my understanding is that you solve the tasks in parallel and hold off on editing the XML until everything is done. Correct?**

That is correct. For the verification stage, in which the author solves each task with the MCP server's tools to confirm its answer, the MCP Server Evaluation Guide in Anthropic's mcp-builder skill says to parallelize the solving. The stated reason is to avoid running out of context. Once the tasks are solved, you accumulate all the answers and make the changes to the evaluation file at the end, rather than editing it after each task.